After an organization deploys `managed-mcp.json`, the claude.ai connectors that Claude Code fetches on its own are suppressed. An administrator who wants those connectors to load next to the deployed file can ask for that through managed settings. The key for this is `allowAllClaudeAiMcps`, and Claude Code ignores it when a developer writes it into user or project settings.